**The Files API on a self-hosted Claude Managed Agents server**

The Files API, in preview on self-hosted Claude Managed Agents servers, accepts an image or a document from a client as a single upload. From then on, any message can show that file to an agent by referring to its ID. It fits three needs: giving an agent images or documents to read, having an agent work on files in its sandbox and return the results, and using the same file in several messages or sessions without another upload.